**`TelemetryDestinationTestResult` (Claude API)**

`TelemetryDestinationTestResult` is the outcome of testing a telemetry destination, an OpenTelemetry destination registered with the Claude API. It appears as `result` in the response of this endpoint:

```
POST /v1/organizations/telemetry_destinations/{destination_id}/test
```

The result is either a `TelemetryDestinationTestSuccess`, with the type `success`, or a `TelemetryDestinationTestFailure`, with the type `failure` and the reason in `error`. The endpoint's response is 200 whether or not the destination answered with a 2xx status.